Adding structured data to a store's products is a step that follows the description cleanup. The order is clean descriptions first, then `Product` schema together with `Offer`. Claude receives this instruction from the catalog refresh guidance, the bulk product-rewriting pass in the seo-ai-visibility skill of Anthropic's small-business plugin, which lives in the anthropics/knowledge-work-plugins GitHub repository.